A code intelligence plugin connects Claude Code to a language server for one language through the Language Server Protocol (LSP). Once that server is running, Claude gains two capabilities. The first is diagnostics after edits: the server's errors and warnings reach Claude when it changes a file. The second is code navigation, which finds definitions and references by symbol instead of by text search. Both work in terminal sessions. Claude Code doesn't start plugin language servers in cloud sessions, so neither capability is available there.